**Binder Gauntlet's warning about GPU quota**

The Binder Gauntlet cluster README in anthropics/life-sciences includes "A GPU quota you know" among the things that Route B needs on Kubernetes, where binder design GPU steps run as batch Jobs. It gives two linked reasons. Jobs submitted beyond the quota sit in `Pending`, and the time they spend waiting there is counted toward the Job's deadline.